Gareth administers developer tools at a company that buys its model access through Amazon Bedrock. His engineers use a mix of terminals, editors, and the desktop app, and he needs to know which Claude Code surfaces can use a third-party provider.

Three work with third-party providers: the Claude Code CLI, the VS Code extension, and JetBrains. JetBrains qualifies because it runs the CLI in the IDE's terminal. Desktop follows different routes. It can connect through an LLM gateway. To run Desktop's Code tab on a supported cloud provider, such as Amazon Bedrock or Claude Platform on AWS, the product to use is Claude Desktop on 3P.

Gareth can therefore set up his terminal, VS Code, and JetBrains users with the provider, and give Claude Desktop on 3P to the engineers who want the Code tab on Bedrock.